Ten cents more should finish it, reasons the operator of a pottery studio's class-schedule agent, which paused at a $15.00 limit. Setting the limit to $15.10 produces a 400: `budget.max_list_cost must be greater than the session's consumed list cost`.

A Claude Managed Agents session's cap can be raised or lowered, but the new value must be strictly greater than the list cost consumed so far (usage priced at public list rates). At a pause, consumption usually sits a little past the old cap, since the request that crossed it was allowed to complete. This session had reached $15.12.

The right base is the session's reported `usage.list_cost`, not the old `max_list_cost`. Adding headroom to $15.12, the update can carry a $17.00 cap, written in cents:

```json
{"budget": {"type": "limit", "max_list_cost": {"amount": "1700", "currency": "USD"}}}
```

The paused work then resumes automatically.